**`client.beta.sessions.list` in the Python SDK**

`client.beta.sessions.list` returns one page of Claude Managed Agents (beta) sessions. The example filters by `agent_id` and sets `limit=1` so that results span several pages. The first page's `next_page` cursor is passed as `page` to fetch the second, and the sessions are read from `.data`. The page object is also directly iterable for forward-only iteration.

```python
first_page = client.beta.sessions.list(limit=1, agent_id=agent.id)
second_page = client.beta.sessions.list(
    limit=1, agent_id=agent.id, page=first_page.next_page
)
for listed_session in second_page.data:
    print(f"{listed_session.id}: {listed_session.status}")
```